**Trying out customer linking before launch**

A developer who wants to rehearse how customers connect their Claude organization to a product has two options under Claude Platform OAuth (beta). One is to use the production app with its test users, which works because every new Linked billing OAuth app begins in the testing status. The other is to register a separate test app in the Claude Console. Connections, test users, status, and the operator service account that bills customers all belong to a single app, so a separate test app has its own set of them.